**New here. My chatbot just adds each new message to the end of the list and resends everything to Claude Mythos 5.1. Do I have migration work to do for preserved thinking?**

No, provided that description is complete. Preserved thinking is the Claude API check that a replayed `thinking` block's `signature` still matches the `system` prompt, the set of `tools` and the earlier messages. An integration that changes nothing already sent never notices it.

The condition includes indirect changes, so confirm a few things. Your system prompt should not come out differently when re-rendered between requests, and your tool list should not grow mid-conversation. Converting messages into your app's own types and back should lose nothing, and no size cap should remove earlier media. If all of that holds, the check won't affect you.